`"type": ["string", "null"]` is how to make a string field nullable in a structured outputs schema (a JSON schema that the Claude API holds output to) for Claude Opus 5.6 or Claude Sonnet 5.6. It replaces OpenAPI's `nullable`, which returns a 400 on those models. If the field has `enum`, `const` or `allOf`, use `anyOf` with `{"type": "null"}` instead:

```json
{
  "anyOf": [
    {"type": "string", "enum": ["celsius", "fahrenheit"]},
    {"type": "null"}
  ]
}
```